Checkout on an online plant nursery sometimes feels slow, and the developer suspects the step where Claude writes a personalized care note. To find out, she has started wrapping each Claude call in hand-written start and stop markers that print to a log file.

The Anthropic PHP SDK can report these calls through OpenTelemetry, the tracing standard in which each operation is recorded as a span. The condition is that the application registers an OpenTelemetry tracer provider. Once it does, the SDK emits a span for every request that it sends to the Claude API, so the hand-written markers around each call can go. The spans can then be sent to the nursery's observability platform, and Anthropic provides a separate setup guide for OpenTelemetry with its SDK that covers that step.